Network access for shell commands in Claude Desktop's Code tab opened up on some third-party (3P) devices on 2026-11-03, with v4.16336.0. Three conditions must hold together: the device is configured only by a local file (a script-copied file counts), `blockReadsOutsideWorkingDirectories` is off, and no egress host list is set. Where Claude Code's sandbox runs, the commands can still be kept off the network by giving an empty list to `coworkEgressAllowedHosts`.